**`/v1/organizations/federation_rules` in the Claude API**

The path `/v1/organizations/federation_rules` is where the Claude API creates and lists federation rules, one of the resource types in workload identity federation (WIF). Sending `POST` performs Create Federation Rule, while sending `GET` performs List Federation Rules.

```
POST /v1/organizations/federation_rules
GET /v1/organizations/federation_rules
```

Neither operation accepts an Admin API key. Both call for an OAuth access token that has the `org:admin` scope.